**Showing interactive components in a Claude conversation**

Some developers want their integration to put interactive UI directly in the conversation with Claude. The components come from the plugin's MCP server, the server that the developer hosts and that the plugin's connector points at. They are built with MCP Apps. A Claude plugin is not required to have this piece, so an MCP App belongs in the package only when such an interface is wanted.